Oluwaseun, an office manager, has two shell tasks before lunch: join a cover letter to a proposal, and cut a ten-page handout into two halves for two workshop groups.

Both can be done with qpdf, a command-line tool covered in the `pdf` skill of the research-agent demo in anthropics/claude-agent-sdk-demos. To merge, the command uses `--empty`, lists the input files after `--pages`, then gives `--` and the output name. To split, it names the input file first, follows `--pages` with `.` and a page range, and again ends with `--` and the output name.

```bash
# Merge PDFs
qpdf --empty --pages file1.pdf file2.pdf -- merged.pdf

# Split pages
qpdf input.pdf --pages . 1-5 -- pages1-5.pdf
qpdf input.pdf --pages . 6-10 -- pages6-10.pdf
```

Each split command writes one range, so the handout takes two commands.